**A version's scan says `warn`, but the `reason` reads like it came from a failure. How can that be?**

Someone may have allowed a failed scan. Content scanning checks newly stored plugin versions, and the Claude Enterprise Plugins API reports the outcome in `content_scan`. In claude.ai, an organization owner can allow a version that failed, as can a member whose custom role can manage **Libraries**. The API can then show that scan with `status` `completed`, `assessment` `warn`, and the `reason` from the failed scan.

You can't confirm this from the response, because no field records that a version was allowed. Every `warn` has two possible origins: the scan raised a real warning, or it failed and a person with that authority allowed the version.